A restaurant chain keeps one master price list and wants an agent to analyze it across many runs. The developer worries that a run might overwrite the list, so he uploads a fresh duplicate before each job as insurance.

Claude Managed Agents (beta) already protects the upload. Files mounted in a session's sandbox are read-only copies: the agent can read them but cannot modify the original uploaded file. He can upload the price list once through the Files API and reference its `file_id` in the `resources` array when creating a session.

Mounting creates a new `file_id` that refers to the instance of the file inside that session, and these copies do not count against storage limits. Whatever the agent does during the analysis, the master list he uploaded stays as it was.